**Speed without wiping a user's folders**

A developer ships a desktop coding assistant, powered by Claude Opus 5.6, that runs on customers' laptops. He wants slow builds shortened, yet fears an agent in a hurry might freeze a machine or delete a directory it mistakes for clutter.

Anthropic's reminder for slow commands, a system message that starts "One of your commands was slow," addresses this in its closing sentences:

```text
Don't save time in a way that could overload the computer, damage the user's project, or make the results less reliable. Before deleting something you didn't create, look at what it contains, and ask first if it holds anything the user didn't mention. Still ask for authorization when you normally would, and keep working if the user asked you to.
```

These lines tell Claude Opus 5.6 to inspect unfamiliar files before removing them, to keep its usual authorization requests, and to continue when the user has asked it to.